`NET:OPEN` in NVIDIA OpenShell's network log records the decision on a connection: which program, host, and port. `HTTP:` records the decision on one request inside an allowed connection.

```
NET:OPEN [INFO] ALLOWED /usr/bin/curl(0) -> api.anthropic.com:443 [policy:claude_managed_agents engine:opa]
```

A request shown with `http://` is one OpenShell has decrypted, and the connection to Anthropic is still TLS. In the claude-quickstarts demo for Claude Managed Agents, lines reading `DENIED api.anthropic.com:443 [reason:L7 tunnel closed ... because policy changed ...]` appear ten seconds after each sandbox start. They come from OpenShell's settings reload and do not mean a request was refused.